**Q: Two teams at the same company use our product, both under one Claude Console organization. Can I give each team its own user profile and link both through linked billing?**

No. In linked billing (beta), a user profile represents a paying customer organization, and the mapping is one to one within an app: one profile per customer organization, and one customer organization per profile.

If the company's organization is already linked to your app through one profile, an attempt to link it through another profile is refused. The reverse is blocked too, since a profile that's already linked to your app can't be linked to a second organization. To move a link, unlink it first and then link again.